**Comparing several Claude models on one eval set**

*I want to run the same 5,000 test cases against Claude Haiku 5.5, Claude Sonnet 5.6 and Claude Fable 5.2. Are any of those shut out of batching?*

None of them are. The Message Batches API, which processes Messages requests asynchronously at a 50 percent discount, is available on every Claude model, including `claude-haiku-5-5`, `claude-sonnet-5-6` and `claude-fable-5-2`. Pick models on the merits of your evaluation.

Individual batch features can be narrower than batching itself. With the extended output beta, for instance, a request for more than 128,000 output tokens fails on Claude Opus 5.6 and Claude Sonnet 5.6 even when the `output-300k-2026-03-24` header is sent.